A video production company has uninstalled the Helm release that connected Claude to its asset library and archived the connection in claude.ai. The developer now wants the leftover keys and tokens off the cluster, with proof that nothing remains.

For a Helm install of a Claude Enterprise MCP tunnel, she first finds the install's Secrets with `kubectl -n mcp-tunnel get secrets`. Then she deletes them and lists what is left:

```bash
kubectl -n mcp-tunnel delete secret mcp-tunnel tunnel-connect
kubectl -n mcp-tunnel get pods,secrets
```

The `delete secret` command must be changed to name each Secret that was found. If she had also created `tunnel-setup` for a setup token, she would add that name to the command. The final list should show nothing from this install, apart from any renewal pods that stay on Argo CD.